**The recommended way to loop over tool calls in Go**

A recipe assistant written in Go gives Claude a tool for checking pantry stock. Someone has to keep the conversation going while Claude calls the tool and works toward a final response. The developer could code that loop by hand, but the recommended approach is to let the Anthropic Go SDK run it automatically. The component that does so is the tool runner, `BetaToolRunner`. It is in beta, and the SDK provides it via the `toolrunner` package.